# How the Cloudflare Containers demo runs a managed-agent session

The directory `managed-agents/self-hosted-sandboxes/cloudflare-containers/` in the anthropics/claude-quickstarts repository runs managed-agent sessions in Cloudflare Containers. It relies on a self-hosted environment, which acts as a work queue: sessions wait there until infrastructure you control claims them.

Three components divide the job.

**The Worker** (`src/index.ts`) is the entry point. Anthropic sends it the `session.status_run_started` webhook, and the Worker verifies the delivery with `client.beta.webhooks.unwrap()`. It then drains the environment's work queue and starts one container for each session it claims. The webhook serves only as a wake-up signal. Every delivery drains everything that is queued, so a single delivery recovers any that were missed.

**The Durable Object**, `SandboxContainer` in `src/container.ts`, is keyed by session ID and owns one container along with that container's lifetime. It streams the session's status in order to renew Cloudflare's `sleepAfter`, which keeps Cloudflare from reclaiming the VM while work is still running inside it.

**The `ant` CLI** runs inside the container, whose entrypoint is `ant beta:worker run`. It serves the session's tools (`bash`, `read`, `write`, `edit`, `glob`, `grep`), heartbeats the lease on the work item, and exits 60 seconds after the session idles.

Two different lifetimes are involved, and each has one owner. The idle policy belongs to the CLI: `--max-idle 60s`, counted after `session.status_idle` with `stop_reason: end_turn`, and any other event resets the clock. The lifetime of the Cloudflare container belongs to the Durable Object.